# Assumptions about data shape to recheck in the Anthropic SDK for Rust

Typed SDKs invite assumptions about what a value contains. Three releases of the Anthropic SDK for Rust changed what such code may safely assume.

**"`stop_details` always describes a refusal."** This stopped being safe in version 0.5.0 (2026-12-22), when `stop_details` in the beta types became a union of several types. One of them, `schema_enforcement_failed`, was added in that release. A refusal's fields should be read only after checking which type the value holds.

**"An unsigned schema keeps negative numbers out."** Structured outputs are responses parsed into a Rust type with a schema. Version 0.2.0 (2026-12-16) started parsing such an output a single time when the type has no limits. The side effect concerns signed fields with an unsigned schema:

```rust
#[schemars(with = "u32")]
quantity: i32,
```

If the type has no other limits, this field accepts a negative number.

**"Every type can hand over fields the SDK doesn't know."** The accessors `field()` and `extra_fields()` were removed from the types in version 0.3.0 (2026-12-18). The unknown fields themselves are still kept and are sent back with the value, but reading one takes either a call to `unvalidated()` on the call or a conversion to JSON:

```rust
serde_json::to_value(&value)?["name"]
```

A program that reads unknown fields this way needs the `serde_json` crate.